**Q: I look after logins at my company. My understanding is that Claude Enterprise supports single sign-on, so access can be managed centrally. Correct?**

Yes. The Claude Enterprise plan includes single sign-on (SSO) together with domain capture. Anthropic's September 10, 2024 announcement of the plan presented the two as a pair and said that they let an organization securely manage user access and centralize provisioning control. They were listed among the plan's security and administrative controls, which Anthropic said prioritize managing and protecting a company's sensitive data. The same list included role-based access with fine-grained permissioning.